Two analysts are merging their slides and find that one rounded heavily while the other kept extra decimals. Neither can point to a rule, and their managing director wants a single approach.

Four rounding principles in the Calculation Verification Reference give them one. The file belongs to the pitch-deck skill of the Pitch Agent plugin in Anthropic's GitHub repository anthropics/financial-services. First, rounding should not materially change a figure, so smaller values need finer precision. Second, "Consistency matters more than precision", which means similar figures get the same rounding. Third, a range rounds down at its low end and up at its high end. Fourth, summary statistics such as the mean and median match the precision of the input data. Under the second principle, the analysts pick one treatment for each kind of figure and apply it across both sets of slides.